The owner of an internal admin tool disputes a "critical" rating, since only administrators can edit the file that triggers the bug. Anthropic's guide "Using LLMs to secure source code", written for work with Claude Opus, says models may inflate severity from insufficient context. They may not know which inputs an attacker controls: a SQL injection is critical through an unauthenticated request but a non-issue through an admin-only config file. Compensating controls, such as an upstream WAF (web application firewall) or authentication, may also be invisible in the code.

The fix is to provide a threat model during triage, stating which vulnerability types matter in the system. Clarifying that "we trust authenticated clients" can simplify or remove a whole class of criticals. One team, finding the model often overconfident, gave its triage agent the same threat model as its discovery agent.